Marek is writing a parser that pairs each tool call in a remote Claude session with its output. One call stays cut off even after he requests the largest size allowed.

The Compliance API's remote session transcript uses two block types. A `tool_use` block has `id`, `name` and `input`, where `input` is a JSON-encoded string. A `tool_result` block has `name`, `tool_use_id` (the call it responds to), `is_error` and `content`, which holds only text items; non-text items are omitted. Both `id` and `tool_use_id` can be null.

Passing `tool_use_input_max_bytes=-1` or `tool_result_max_bytes=-1` requests full content up to the server-side maximum. But `truncated` is also true when the arguments or result are withheld, whatever limit the request sets, and `-1` does not bring withheld content back. Marek's parser must accept such blocks as incomplete.